`watchlist`, a skill in the Common Room plugin for Claude, sweeps the user's accounts and champions for what changed since the last check: intent spikes, new people engaging, buyers who left and champions who moved to a new company. It scores each champion's new company against the user's ICP (ideal customer profile), ranks what to act on, and hands the follow-up to research, outreach or Contact Actions (the plugin's `contact-actions` skill). The plugin's README says it works well as a scheduled run.